"Which of our teams have their own Claude Code rules, and how do they rank against each other?" An engineering director at a publishing house puts this question to the operations analyst who maintains the company's tooling reports.

The analyst can get the answer from the Claude API's beta endpoint List RBAC Group Claude Code Managed Settings:

```
GET /v1/organizations/claude_code/managed_settings/rbac_groups
```

An RBAC Group is a group that members of the organization belong to. This call lists the RBAC Groups that have Claude Code managed settings, which covers the first half of the director's question. The results come highest precedence first, which covers the second half: the group at the top of the list outranks those below it, so the analyst can report the groups in the sequence they arrive. For a closer look at any single group, appending `/{rbac_group_id}` to the path retrieves that group's settings.